**`completions.create` and its two prompt constants**

`completions.create` breaks under the `anthropic` Python SDK 1.x, along with the constants `HUMAN_PROMPT` and `AI_PROMPT`. Each use has to be ported to the Messages API of the Claude API. The port also raises a question that the person doing the edit should surface and not settle silently: which model the call will use. That choice belongs to the project owner. A search finds the affected lines:

```bash
grep -rnE "completions\.create|HUMAN_PROMPT|AI_PROMPT" src/
```